**Q: We run two MCP servers behind one authorization server. Once I trust a customer's Claude Managed Agents, how do I keep them to the right server and permissions?**

Two of the required checks on a workload authorization grant (beta, available by request) cover this. The grant is the JWT Anthropic sends your token endpoint, along with `resource` and sometimes `scope` parameters.

The resource check confirms that `resource` identifies an MCP server this customer is allowed to use. A customer entitled to only one of your servers fails it when asking for the other.

The scope check confirms that the caller is allowed the scopes listed in `scope`, such as `tickets:read`. When `scope` is absent, confirm instead that the caller is allowed your default scope.